Two thirds of a reported improvement disappeared in one measured eval when the scoring was redone: +9 points became +3. A developer searching for a cheaper Claude configuration should read that result as a warning that a score delta depends on how well the outputs were graded. The check that exposes this kind of inflation is a grader audit with re-grading, done before the claimed win is believed.